`reg-change-monitor` is the scheduled agent in the Regulatory Legal plugin for Claude. It checks regulatory feeds and posts a filtered digest, with the filtering done by materiality threshold, the setting that the plugin's `cold-start-interview` skill learns from the user. The agent runs at the cadence set in this file:

```
~/.claude/plugins/config/claude-for-legal/regulatory-legal/CLAUDE.md
```